# Code review: a `fallbackModel` chain for Claude Code

**Change under review.** A developer who works mostly in auto mode added a fallback model chain, the ordered list of models that Claude Code tries when the primary model is overloaded or unavailable:

```json
{
  "fallbackModel": ["claude-haiku-5-5", "claude-opus-4-6", "sonnet"]
}
```

The allowlist that applies to this developer, the `availableModels` setting, is `["sonnet", "claude-opus-4-6"]`.

**Comment 1: the first entry will never run.** The allowlist contains no Haiku model. Claude Code drops any chain entry that `availableModels` doesn't permit at the moment it reads the chain, so `claude-haiku-5-5` is gone before any request fails. Remove it, or get it added to the allowlist.

**Comment 2: order the remaining entries by preference.** Claude Code tries entries one at a time, in the order written, and stops at the first model that accepts the request. With Haiku dropped, `claude-opus-4-6` is tried before `sonnet`. Swap them if you would rather land on Sonnet.

**Comment 3: a pinned name doesn't break the chain.** If an entry can't be reached, for example because a model pinned in settings has been retired, the request fails over to the next entry. The dead entry is still worth cleaning up, since Claude Code caps a chain at three models.

**Comment 4: check auto mode support.** In auto mode, Claude Code skips chain models that auto mode doesn't support. It does the same in plan mode while the classifier reviews commands. Confirm that at least one entry is a model that auto mode supports, or every entry will be skipped in those modes.

**Revised setting:**

```json
{
  "fallbackModel": ["claude-opus-4-6", "sonnet"]
}
```